An aquarium-care chatbot has unit tests for its new history-shrinking step, with one mock for success and one for an HTTP error. A colleague points out a missing case.

On the Claude API, an on-demand compaction request (beta `compact-2026-09-04`, `"compaction": {"type": "summarize"}`) has two response shapes, and both are HTTP 200. On success, `stop_reason` is `"compaction"` and the content is one signed `compaction` block and nothing else. When no summary could be written, there is no block, `content` is empty, and `stop_reason` is the summarization call's own, as in this fragment:

```json
"content": [],
"stop_reason": "max_tokens"
```

The chatbot needs a third mock for that second shape. Its code should check for `stop_reason: "compaction"` before dropping any messages about tank history. Otherwise it keeps the full conversation and either resends or continues without a summary.